**Q: My agent on the Claude Messages API keeps picking the wrong tool, or calling one when it shouldn't. My tool descriptions already explain what each tool does. Isn't that enough?**

Explaining what a tool does covers only part of the job. Each tool's description should also say when to call that tool and when not to call it. After rewriting the descriptions, test the tool calls with an eval, meaning a test that checks whether the agent makes the calls you expect. The third step is to turn on strict tool use. Those three measures together are the recommended way to get tool calls right in a Messages API agent: descriptions that cover when and when not to call, an eval, and strict tool use.